Anthropic's Claude Cowork deployment guide tells teams that don't know where to start to ask Claude. They point Claude Cowork at the department's recent intake, whether tickets, requests, email volume or whatever system holds the queue, and ask it to categorize the work and show where the time goes. The guide counts this as a Level 1 task, meaning Claude is handed real work and returns a finished deliverable. Anthropic's Legal team did this with 742 Jira tickets, and the analysis reshaped how they structure intake.